A backend engineer's warehouse assistant shows Claude's reply as it arrives. Ever since he let it call an inventory lookup, fragments of braces and quoted keys have leaked into the chat window, because his code prints every incremental update.

Those updates are content block deltas from the streaming Claude API. According to a reference answer in the Claude Cookbook's Retrieval Augmented Generation guide (published July 2, 2024), they came in two types. Text deltas carry text content updates, which belong on screen. Input JSON deltas carry partial JSON strings for tool use inputs, which are the fragments he is seeing.

His handler should route the two types separately. Partial JSON strings arrive in `content_block_delta` events and need to be accumulated. The complete JSON can be parsed once a `content_block_stop` event is received, using Pydantic or SDK helpers.